**Running Claude Code inside an unprivileged container, sandbox on. I get `Can't mount proc on /newroot/proc`. Which setting do I need?**

Look at `sandbox.enableWeakerNestedSandbox`. The message comes from bubblewrap, one of the packages installed for Claude Code's Bash sandboxing on Linux and WSL2, and bubblewrap can print it when Claude Code runs in an unprivileged container. Bash sandboxing is the feature that places Claude's shell commands in a sandbox with limits on where they write and which hosts they reach. The setting addresses this error at a price: `sandbox.enableWeakerNestedSandbox` exposes process information that the sandbox would otherwise hide, so weigh that exposure before you use it in your container.